Nobody has to state a latency request twice or spell out every detail before work on a Claude API project begins. A developer might supply just a project path, or just one change they are curious about; a target or a question works too. Gaps are filled with a sensible assumption that is stated openly, and the work continues. This applies to whatever is typed after `/claude-api latency-optimize` in the claude-api skill, and equally to a plain-words request that leads to the same latency workflow.